**Q: All the security testing on Claude Duet was done in-house by Anthropic, wasn't it? No outside eyes?**

There were outside testers. An external penetration-testing firm tested Claude Duet with access to Anthropic's source code. Anthropic's post "Claude Duet safety, privacy, and security," published October 23, 2026 and updated December 10, 2026, also said that a follow-on engagement was running. That engagement covered two components: the cloud browser that Claude Duet drives, and the sign-in form where users enter website passwords. Claude Duet is also in scope of Anthropic's public bug bounty program.